The Jotform App Builder listing in the Claude marketplace shows how the connector is used by giving sample prompts. For creating an app, it offers "Create a menu app for my restaurant with food categories, prices, and online ordering". For customizing one that already exists, the prompt names the app: "Open my 'Employee Onboarding' app and add a welcome page, onboarding form, and resource section for new hires".